**Download Plugin Version Archive and the Compliance API activity feed**

Download Plugin Version Archive, an organization endpoint of the Claude API, downloads one Plugin version's `.zip` archive exactly as stored:

```
GET /v1/organizations/plugins/{plugin_id}/versions/{version}/content
```

Some of these downloads can leave a record. When the Plugin comes from a member's personal plugin marketplace, the download can be recorded on the Compliance API activity feed. The stated scope of this recording is Plugins from members' personal plugin marketplaces.